A graduate student spends hours in a single Claude Code session refactoring simulation code. Claude Code compacts the conversation at a point he finds inconvenient, and he wants some say over when, or whether, that happens.

Automatic compaction is the step Claude Code takes as the session's context fills up, and two settings control it. `autoCompactEnabled` turns automatic compaction off or on. `autoCompactWindow` sets how full the context gets before Claude Code compacts. If timing is his only complaint, `autoCompactWindow` is the key to adjust, and `autoCompactEnabled` is the one for switching the behavior off.

Both keys can go in any settings file: `~/.claude/settings.json`, the project's `.claude/settings.json`, `.claude/settings.local.json`, or managed settings deployed by an organization.